Decoding the signed token that his karaoke-playlist describer receives from Kubernetes, a developer finds a handful of fields and cannot tell which one says "this cluster" and which says "this service." He needs the answer to set up keyless Claude API access.

In Workload Identity Federation, where a workload exchanges its identity provider's JWT for a short-lived Anthropic token, the fields (called claims) divide the job. The `iss` claim identifies the identity provider. Its exact value is what he registers as the issuer URL of the federation issuer, for example `https://oidc.eks.us-west-2.amazonaws.com/id/EXAMPLE`.

The specific workload is identified by `sub` together with other claims. These are what a federation rule's match conditions test, for instance a `subject_prefix` of `system:serviceaccount:prod:worker`. So `iss` tells Anthropic who signed the token, while `sub` and its companion claims tell Anthropic which workload is presenting it.